**Estimating architectural fit and checking cost before a port**

Two early unknowns in a language migration are how well the design carries over and how expensive it will be to check the translated code. For the first, Anthropic's Claude Code Migration Kit asks if a one-to-one translation of the architecture yields idiomatic code in the new language, or if restructuring is required. For the second, the measured time of today's build and typecheck is the starting point, and any estimate for the new language must disclose the scaling assumption used. They are the structure-preserving-or-redesign and verification-cost calls of `prompts/00-feasibility.md`.